**Q: Claude Desktop, `sshTransport` set to `builtin`. Which parts of my SSH config still count?**

Six things from the host's entry in `~/.ssh/config` apply when Claude Desktop's built-in SSH client makes the connection for a remote session: the hostname, the port, the user, the identity file, the SSH agent and `ProxyCommand`. `ProxyJump` isn't among them, because it works only with the device's OpenSSH client, so use `ProxyCommand` to get through a bastion. The identity file comes with a catch: the built-in client skips one that is protected by a passphrase. If you want `ssh` itself to read the entry, set `sshTransport` (Claude Desktop 1.52386.0 or later) to `system-openssh`. That change affects new connections only.